**Q: For my dashboard of Access Transparency events, I want columns for reviewer name, team, reason and time. Which fields map to those?**

Three of the four are available. An `anthropic_access` event in the Compliance API Activity Feed, written when Anthropic personnel view your covered content, gives you:

- Team: `accessor_department`, for example `Safeguards`
- Reason: `reason_code`, for example `safety_review`
- Time: `accessed_at`

Remove the reviewer column, because the individual employee's identity is not disclosed. The `actor` object has the same value on every event:

```json
"actor": { "type": "anthropic_actor", "email_address": null }
```

The department is as specific as the attribution gets.